**Q: Azure permissions needed for Claude CMEK setup?**

To set up customer-managed encryption keys (CMEK) for Claude with Azure Key Vault, you need three abilities in Azure:

1. Creating keys in the key vault.
2. Assigning role-based access control (RBAC) roles on that vault.
3. Creating service principals in your Entra tenant.

The third one comes from the Application Administrator role, the Cloud Application Administrator role, or an equivalent custom role. Each ability matches a setup step. You create a service principal for Anthropic's application, `anthropic-cmek-client-us`, in your tenant. You create the key in the vault. Then you assign that service principal a role on the key so that Anthropic can use it.